Marketing copy can contain claims that have to be substantiated, claims that should be reframed and claims that ought to be cut. Finding them is a task covered by the Product Legal plugin on the Claude marketplace. A user can start it with "can we say this", "check these claims" or "review this marketing copy", each of which triggers the `marketing-claims-review` skill.